A command-line tool drafts release notes from a git log using Claude. At present every call ends in `?`, so a rate limit or a slow response aborts the program exactly like any other failure. Its author wants friendly messages for those two cases and normal propagation for the rest.

One `match` on the result does this in the Claude API Rust SDK (`anthropic` crate, in beta):

```rust
use anthropic::{ApiErrorKind, CallError};

match client.messages().create(params).await {
    Ok(message) => println!("{}", message.text()),
    Err(CallError::Api(error)) if error.kind() == ApiErrorKind::RateLimit => {
        eprintln!("Rate limited: {error}");
    }
    Err(CallError::Timeout(error)) => eprintln!("Timed out: {error}"),
    Err(error) => return Err(error.into()),
}
```

`client` comes from `Client::from_env()` and `params` is a `MessageCreateParams`. The guard on the second arm picks out rate limiting among API errors by `kind()`. The third arm catches timeouts by variant. The final arm converts anything else with `.into()` and returns it, which suits a function returning `anthropic::Result<()>`.